**Two comparisons that reveal an altered conversation**

When traffic to the Claude API passes through a third-party library or proxy, put your outgoing request next to the one that the intermediary forwards and look for differences. When you have no error, just a hunch, and Claude Code isn't involved, record every request body from a conversation where compaction happens or tools change. Set aside the turns that each request adds, and check the rest against the request before it. Both methods track down failures of the prefix check, which ties a thinking block to its preceding content on preserved thinking models such as `claude-sonnet-5-6`.